# Exercises: Which `ant apply` Command Fits?

These exercises use `ant apply` (`ant` CLI 1.30.0 or later), which creates and updates Claude API resources from files and tracks them in a lockfile named `claude-lock.json`.

**Exercise 1.** A memory store's file was deleted from the repository, yet the resource remains and each run warns about it. Remove it.

*Answer:* Run `ant apply --prune`. The flag removes resources that the lockfile lists but that no file declares. The memory store is archived; a skill would be deleted.

**Exercise 2.** A colleague archived an environment in the Claude Console. The command now exits with `refusing to apply`. The files are correct and nothing else was touched.

*Answer:* Run `ant apply --force`, which applies even where a resource was changed, archived or deleted outside the files. Confirming that no other outside edits exist matters, because the flag overwrites those too.

**Exercise 3.** An agent references a skill by GitHub URL. The branch has new commits, but repeated applies leave the skill as it was.

*Answer:* That is the expected behavior, since the skill stays pinned to the commit stored in the lockfile. Run `ant apply --upgrade` to re-resolve it.

**Exercise 4.** A developer switches credentials to a second workspace, and the lockfile is refused.

*Answer:* Its recorded workspace doesn't match the credentials. Each organization or workspace needs its own lockfile, selected with `ant apply --lock-file <path>`, which bypasses the usual upward search from the current directory.

**Exercise 5.** The plan omits resources that have no changes, and you want to see them along with complete field values.

*Answer:* Add `--verbose`, or its short form `-v`.